**Interview question with a model answer: the all-`null` plugin report**

*Question.* You maintain a weekly report built on the Plugins API, which lists and manages plugins for a Claude Enterprise organization. This week all 40 plugins appear, but none has a `description` or `release_notes`. The request succeeded. What do you investigate?

*Model answer.* I would first ask whether the organization uses a customer-managed encryption key. If so, that key encrypts each version's files along with exactly five fields: `display_name`, `description`, `manifest_version`, `release_notes`, and `components`. The two blank columns belong to that set, so I would look at the other three.

If all five are `null` across the whole response, an unavailable key is a plausible cause. In that state reads and lists normally still succeed. The API substitutes `null` for the encrypted fields and returns everything else as usual, which explains why the plugin count looks right while the text is missing.

I would still publish the inventory portion of the report, since the unencrypted fields remain valid. I would label the five columns "unavailable" and would not flag the authors for missing documentation, because a `null` during an outage does not show that nothing was declared.

*What the interviewer listens for.*
- The candidate names all five fields and mentions that files are encrypted too.
- The candidate treats the pattern as a hint ("may be unavailable") and checks the key's state.
- The candidate says "normally succeed", since the same reads can return `503` while the key is out.